Before shipping a repository security scanner, a developer wants to know how quickly Claude would use a 100,000-token allowance. Her agent has one `bash` tool.

The Claude API's task budget, a beta feature (header `task-budgets-2026-03-13`) supported on models such as `claude-opus-5-6`, gives Claude a countdown across an agentic loop. She would set `task_budget: {type: "tokens", total: 100000}` in `output_config`. An illustrative three-request audit is counted like this:

| Request | Counted against budget | Remaining |
| --- | --- | --- |
| 1 | 5,000 (thinking plus tool call) | about 95,000 |
| 2 | 6,800 (2,800 tool result plus 4,000 thinking and tool call) | about 88,200 |
| 3 | 7,200 (1,200 tool result plus 6,000-token final report) | about 81,000 |

Each row charges only the newest tool result and what Claude generates. She can estimate her own audits the same way, adding new tool output to new generation for each request.